Customers of a hardware store type questions into a kiosk, and the Ruby program behind it currently dumps whole event objects on the display. What the screen needs is just the agent's words.

On a Claude Managed Agents stream, text replies arrive as `:"agent.message"` events. Each has `event.content`, a list of blocks, and `block.text` holds the text of a block. The stream carries other event types as well, so the `case` ends with an `else` branch that ignores whatever the program does not handle.

```ruby
stream = client.beta.sessions.events.stream_events(session.id)
# send the customer's question after opening the stream
stream.each do |event|
  case event.type
  in :"agent.message"
    event.content.each { |block| print block.text }
  else
    # skip the rest
  end
end
```

The type is a Symbol in the Ruby SDK. A complete loop also adds branches for paused tool calls, idle status, errors and termination.